**`client.files.list` and pagination**

`client.files.list` enumerates files held by the Claude Files API, and in the Anthropic Ruby SDK its result supports `auto_paging_each`. That helper iterates over the listed files across pages, so the loop is not limited to the first page of results:

```ruby
client.files.list.auto_paging_each do |file|
  p file
end
```

As with the rest of `client.files`, this needs SDK 1.64.0 or later and is called with no beta header.